**Q: I ran a vendor review that named four approvers, but I never ran `escalation-flagger`, so there are no draft files in the folder. With nothing to compare against, the stakeholder-summary skill skips the reconciliation, doesn't it?**

A: It doesn't skip it. In the commercial-legal plugin of Anthropic's claude-for-legal repository, the stakeholder-summary skill covers this case directly. When the upstream review named approvers and the folder holds no drafts from `escalation-flagger`, the skill that routes findings to approvers, Claude is told to treat the routed count M as 0. The reconciliation block then lists all N named approvers as unrouted. For this review the status would show 0 of 4 escalation targets routed, with all four approvers listed. The skill regards the absence of drafts as a result worth reporting: "That is the finding."